A DAO treasurer looks at a transaction diagram and notices that a large transfer is labelled 1.2M while a small one reads 0.033. He asks why the numbers are written so differently.

The `tres-tx-story` skill in the TRES Finance plugin for Claude Code formats the amount in each arrow label according to its size. An amount of 1,000,000 or more appears in `"1.2M"` style, with one decimal. An amount of 1,000 or more appears as `"264K"` or as a comma-separated integer such as `"12,233"`. An amount of 1 or more is rounded to at most 2 decimal places. An amount under 1 keeps up to 4 significant figures, as in `"0.033"`. Formatting the amount is the first label step in the skill's pre-render checklist. A label that turns out too wide for its arrow is shortened further.